A construction-estimating product is designed like an org chart: a director agent calls an electrical manager agent, which calls its own pricing and measuring helpers. Saving the director fails with a validation error, although the manager works fine alone.

Claude Managed Agents (beta) allows one level of delegation only. A coordinator can delegate to the agents on its roster, but a roster member must not have its own `multiagent` field set. The rule is enforced, not silently flattened: rostering an agent with `multiagent` set, whether of type `multiagent_20261001` or the older `coordinator` type, fails the agent create or update.

The manager triggers the error because it is itself a coordinator. The developer can flatten the design by listing the pricing and measuring agents directly in the director's `subagents.predefined_agents`, which holds up to 20 entries. If an electrical specialist is still wanted, it must be an agent without `multiagent`.